An education company has three Claude API workloads, each with its own long, repeated instructions: a busy homework helper, a tutoring chat where students pause for 20 minutes, and a nightly grading job. The team wants one rule for how long stored prompts should live.

Claude's prompt caching offers two lifetimes (TTLs), and the deciding measure is the gap from the start of one request to the start of the next request sharing that prefix.

- Under 5 minutes, like the homework helper: use the default 5-minute TTL, `{"type": "ephemeral"}`.
- From 5 to 60 minutes, like the tutoring chat: use the 1-hour TTL, `{"type": "ephemeral", "ttl": "1h"}`. On Claude Fable 5.2, Fable 5.1 and their Mythos counterparts, a `max_tokens: 0` keep-alive request is usually cheaper.
- Over an hour, like the grading job: neither TTL helps directly, so re-warm on a schedule or accept the miss.

Both values go in `cache_control`.